An editor at a trade magazine runs a Python fact-checking job on long features. She wants the same sequence every time: check each claim, then challenge each verdict. Her current setup leaves the order of steps up to Claude as it goes.

That is how a single agent and subagents (workers spawned by a lead agent) operate in the Claude Agent SDK: Claude decides turn by turn what runs next. A dynamic workflow moves that decision into a JavaScript script that Claude writes and the Claude Code runtime executes. The script decides what runs next, so every claim gets the same treatment and the verification pass runs because the code says so.

To switch, she allows the `Workflow` tool in `allowed_tools` and writes "use a workflow to…" in her prompt. This needs `claude-agent-sdk` 0.2.90 or later and uses more tokens.